An offboarding job that sends removal requests and ignores the results can leave a departed person with access to a Claude Platform organization or workspace. Nothing is revoked when such a request fails: the access stays as it was. For this reason, confirming the success of every access-removing request is one of the best practices for automating with the Admin API.